A database-migration agent works through hundreds of tables in one long Claude API conversation. Its developer wants to shrink old history on the server and also to stop uploading that history with every call.

Two kinds of feature address these goals. Context editing clears older content and compaction summarizes it, while a message thread lets calls after a conversation's first send only new messages. They serve the same long conversations, so the developer checks the thread's unsupported features. Where the thread excludes a lever the agent needs, the two are measured as alternatives: one build with the thread and one with context editing or compaction.

Anything used in place of the excluded lever changes what the model reads. The threaded build therefore gets a fresh recall check on the eval, such as whether a column mapping agreed early is still applied late.